**`parentSettingsBehavior: "merge"` and saved logins in Claude Desktop**

`parentSettingsBehavior: "merge"` came up in a warning to Claude Desktop admins with Claude Code 2.1.341 (December 9, 2026): without it, any setting placed in managed settings turns the sandbox off. Admins were told to set `sandbox.credentials.preset` to `"none"` in managed settings so that sandboxed commands kept access to saved SSH, cloud and similar logins. The release paused the hiding of those logins in Desktop, with two exceptions: telemetry turned off, and third-party providers where Claude Code's own settings turn on the sandbox.